**Q: Which skills come with Baton?**

The Baton plugin for Claude Code includes five:

- `baton-doctor` checks that Baton's hooks really run on the machine.
- `baton-inventory` maps work already on the machine into Baton task folders.
- `baton-key` guides the user through obtaining and storing an OpenRouter key for Baton's review tools.
- `baton-plan` starts a large or multi-direction task, goal first.
- `baton-task` forms a task before any research or action on it.

These skills sit alongside Baton's four local hooks. Together they make up a plugin whose aim is that tasks, decisions and next steps survive between Claude Code sessions.